Adaptive thinking at `xhigh` effort changes where Claude Sonnet 5.5 does its working when JSON is requested through the prompt and structured outputs aren't in use. The reasoning goes into the model's thinking, and the response text is nearly always the JSON with nothing else. Output token totals remain roughly equal to those at `high` effort, since the working has been relocated from the visible text to the thinking.